Someone may reach your connector through a plugin (a bundle of connectors and tools) that you didn't publish. That is why your product's name belongs on any page you show before sending the person to Claude's approval page. In beta sign-up with Claude, a request carrying `idp_hint=claude` leaves your authorization server two choices: redirect straight to approval, or first display one button that uses an allowed phrase. The second choice is the optional Continue with Claude page.